Spending the whole token budget is acceptable if the final report needs it, according to the workflow that Claude follows when assembling initiating-coverage research. That workflow also demands full text for each report section, every Task 4 chart placed through the document, and each financial table pulled out of the Excel model. The demands come from Task 5, Report Assembly, in the initiating-coverage skill of Anthropic's financial-services repository.